**Q: I'm new to administering Claude for Government and a bit nervous. If I add a plugin for my organization, will it wipe out the ones our tenant administrator already set up?**

It won't. In Claude for Government Config, plugins and connectors are collections. A collection is a kind of setting that accumulates entries from each level of the chain, which runs from the Anthropic default through the tenant, tenant-wide group settings and the organization to organization group settings. Your organization's entry adds to what the tenant set up.

Don't expect every list on the Config page to behave like this. Lists such as network hosts are simple values, so a lower level's list replaces the one above it.